Download Plugin Version Archive, the endpoint in Anthropic's Plugins API that returns one plugin version's `.zip` to Claude Enterprise organizations, leaves no record on the Compliance API activity feed when the plugin is organization-owned. Recording on that feed is possible only for plugins in members' personal marketplaces, where a `claude_plugin_archive_accessed` event can be written but is not guaranteed.